**Give me the list: which External Storage endpoints require an access token?**

For a Claude Console organization, these Admin API requests are sensitive actions because they affect where data is stored or how it's protected. By default each needs an access token with the `org:admin` scope rather than an API key:

```
POST /v1/organizations/external_storage
POST /v1/organizations/external_storage/{external_storage_id}
POST /v1/organizations/external_storage/{external_storage_id}/activate
POST /v1/organizations/workspaces/{workspace_id}/archive
```

In order, they create External Storage, change it, activate it, and archive a workspace. The archive request is on the list under a condition: it counts when the workspace has External Storage attached. Assigning External Storage to a workspace is a separate sensitive request, made on the workspace endpoints with `inference_data_privacy`.